**Get Workspace endpoint and AWS KMS key policies**

Get Workspace is the Claude Platform endpoint that reports a workspace's compartment ID, in the field `compartment_id`. That ID is what an AWS KMS key policy lists to let the workspace use a customer-managed encryption key (CMEK) that has been limited to specific workspaces. In the policy's `AllowAnthropicCMEKCrypto` statement, it replaces the placeholder in this part of the condition:

```json
"StringEqualsIfExists": {
  "kms:EncryptionContext:anthropic:compartment_uuid": ["<COMPARTMENT_UUID>"]
}
```